**Shipping a small breaking change in the Anthropic Python SDK**

A minor change that is technically breaking does not trigger a new major version of the Anthropic Python SDK. The contributor explains the compatibility impact in the PR, because majors are rare and decided by a maintainer. Larger risks are handled by protecting existing callers: renamed or removed names retain an alias, implicit behaviour that is new comes with an off switch, and behaviour users might rely on changes only after a deprecation cycle or at the next major. The anthropic-sdk-python CLAUDE.md groups those protections under "Keep old code working."